Some users of Claude Fable 5, Fable 5.1, or Fable 5.2 would rather have a conversation pause on a blocked request than have it move to another model automatically. During that pause there are two choices: send the unchanged message to a less capable model by hand, or reword it and try the same Fable model again. To get this behavior, Claude Code users open Config > MODEL & OUTPUT, and others open Settings > Capabilities. There they turn off "Switch models when a message is flagged".